**Q: I'd rather Claude Desktop not install its programs on our Linux SSH hosts. Can we supply them ourselves?**

In third-party (3P) deployments you can, through a beta setting. Claude Desktop v18.19841.1 (2026-12-01) added `sshHostProgramsPreinstalled` (beta), which you set by device management. With it, the app runs the programs that it would otherwise install on a Linux SSH host only from a root-owned folder that you, the administrator, fill.

That makes the folder a recurring task. Fill your hosts for each Claude Desktop release before devices update to it. Devices that update before the hosts are filled can't connect to them.